**Annotated pseudocode: failure branches for sign-up from a Claude connector**

The sketch below is language-neutral pseudocode for an authorization server that supports sign-up from a connector through signing in with Claude (beta). `saved` is Claude's authorization request, stored under the random value that the server sent as `state` in its sign-in request to `auth.claude.com`.

```text
on callback from auth.claude.com:
  if state matches no saved request and no flow our product started
     or iss is missing or wrong:
    redirect to our own error page
  if result is access_denied:
    keep saved; show login page with cancel
    on cancel: redirect to saved.redirect_uri, error=access_denied, saved.state
  if sign-in failed another way:
    keep saved; offer retry
    if it still fails: redirect to saved.redirect_uri, error=server_error, saved.state
  if email matches an account that needs a login first:
    keep saved; ask for a new login

on decline at permission screen:
  redirect to saved.redirect_uri, error=access_denied, saved.state
```

The first branch is the only redirect shown that stays on your site. An unrecognized `state`, or a bad or absent `iss`, must not send the browser to Claude's `redirect_uri`. A `state` from a flow that your product began itself is legitimate and doesn't trigger this branch.

"Keep saved" appears three times: after `access_denied` from your sign-in request, after any other failure of that request, and when an email match requires a login. In each case the person still has a way to finish connecting.

The two error values have separate jobs. `error=access_denied` reports a person's choice, either a cancel on the login page after a denied sign-in or a decline on the permission screen, where people allow a client such as Claude to access their account. `error=server_error` is sent only after a retry was offered and the sign-in request failed again.